**Linking the pool's identities to the account Claude acts as**

Owen, a site reliability engineer, has created an account in Google Cloud just for Claude and given it read roles. He wonders what still has to happen before Claude in his team's Slack channel may act as it.

For a Claude Tag Google Cloud identity connection with a service account, two steps remain on the Google side. First, enable the IAM Service Account Credentials API in the service account's project. Second, grant **Workload Identity User** (`roles/iam.workloadIdentityUser`) to the same member used in the form without a service account. That is a `principal://` member for one agent (Claude's identity in one Slack channel), or this set for all the organization's agents when `attribute.org` is mapped from `assertion.tenant`:

```text
principalSet://iam.googleapis.com/projects/123456789/locations/global/workloadIdentityPools/claude/attribute.org/<your organization ID>
```

Owen substitutes his project number, pool ID, and organization ID. The grant belongs on the service account's own IAM policy rather than on the project.